**Fixed cutoffs versus MAD filtering in single-cell QC**

Cells in a single-cell RNA-seq dataset can be filtered either by a fixed number or by their distance from the dataset's own median. The scverse QC guidelines, a reference file of the single-cell-rna-qc skill in the bio-research plugin of Anthropic's knowledge-work-plugins repository, favor the second approach, measured in Median Absolute Deviations (MADs).

| | Fixed threshold | MAD-based filter |
|---|---|---|
| Example | "remove cells with <500 genes" | 5 MADs on log-transformed gene counts |
| Basis | Arbitrary, not data-driven | Adapts to the dataset |
| Behavior | Fails because protocols, tissues and species differ | Robust to outliers |

Gene detection, the number of genes with at least 1 count in a cell, shows the problem. The guidelines put the typical range at 200-5,000 genes per cell, so a 500-gene cutoff falls inside that range. Low values do indicate poor capture, but it is very low values, under 200, that suggest technical failures. The metric also correlates strongly with count depth.

The recommended setting is 5 MADs for both count depth and gene counts, each log-transformed to deal with the shape of the distribution. This catches extreme outliers such as empty droplets and debris while keeping rare populations, and the gene filter says the most when paired with the count filter.

Such defaults lean toward keeping cells on purpose. The guidelines give four reasons: strict filtering may drop rare but viable cell types, some healthy cells naturally have extreme values, filtering more later is easier than recovering lost cells, and modern normalization methods cope with moderate quality variation.